Material Weakness is defined by the sox-testing skill, in the finance plugin of Anthropic's knowledge-work-plugins repository, as "A deficiency (or combination) such that there is a reasonable possibility that a material misstatement will not be prevented or detected on a timely basis." It is one of three categories Claude uses in step 6 of the skill's SOX testing workflow, and it is more severe than a Significant Deficiency. Assessments of this kind should be reviewed by qualified financial professionals before use in audit documentation.